Translating a streaming tool runner example from another language into Rust will not work line for line, because there is no equivalent object to create. Python's `tool_runner(..., stream=True)` and Go's `NewToolRunnerStreaming` rely on a beta helper that Claude's Rust SDK doesn't have. A Rust application that gives Claude tools must process the tool calls, return their results and track the conversation in its own code. That approach is called the manual loop.